**My workspace-scoped key works elsewhere but gets a 401 on the Claude IP allowlist API. How do the auth statuses break down?**

Workspace-scoped credentials aren't accepted by the Admin API's IP allowlist endpoints (beta). The three statuses mean:

- **401:** The credential is absent, invalid, scoped to a workspace, or was created for a parent organization rather than inside one of its organizations.
- **403:** An Enterprise Admin API key is missing the needed scope, or the linked account's role can't manage the allowlist.
- **404:** You omitted `anthropic-beta: admin-ip-allowlist-2026-10-22`, your access token has no `org:admin` scope, or the credential doesn't fit your organization type. Individual Claude Console accounts and organizations unable to use these endpoints see 404 as well.

If a 404 persists with the header and a proper credential, contact Anthropic support.